Fable, Mythos and Haiku models are among those that support Claude structured outputs, the stable feature for output that follows a JSON schema. Their supported IDs are:

- Fable: `claude-fable-5`, `claude-fable-5-1`, `claude-fable-5-2`
- Mythos: `claude-mythos-preview`, `claude-mythos-5`, `claude-mythos-5-1`, `claude-mythos-5-2`
- Haiku: `claude-haiku-4-5-20251001`, `claude-haiku-5-5`